**Which fields of the Managed Agents file resource need `anthropic.String(...)` in Go? I keep wrapping the wrong one.**

`MountPath` is the wrapped one. `anthropic.BetaManagedAgentsFileResourceParams` describes a file mounted into a Claude Managed Agents session. Its `FileID` takes the uploaded file's ID as a plain string, while `MountPath`, the location where the file appears, is written as `anthropic.String("/data.csv")`.

When creating a session, a pointer to this struct goes in the `OfFile` variant of an `anthropic.BetaSessionNewParamsResourceUnion`, which is an element of the `Resources` slice:

```go
Resources: []anthropic.BetaSessionNewParamsResourceUnion{{
    OfFile: &anthropic.BetaManagedAgentsFileResourceParams{
        FileID:    file.ID,
        MountPath: anthropic.String("/data.csv"),
    },
}},
```

Here `file` is the value returned by `client.Beta.Files.Upload`.